**Which Claude Tag operation deletes even running sessions?**

Running sessions are deleted along with other sessions and their transcripts. So are the scheduled tasks known as routines, the artifacts published from the Slack channel, and the memory Claude carries about it between sessions. Stored settings go, as do Bundle attachments, though each Bundle and what it contains survives. Configuration invisible to the API, like the channel's own skill, plugin, and channel manager lists, is deleted as well. All of this results from removing a channel, which the Claude Tag API (beta, Claude Enterprise only) supports, although certain data can stay behind.